**What values go in `anthropic-version` and `anthropic-beta` for a Bedrock session delete? I assumed the two dates would match.**

They differ in Anthropic's example request. For Delete Session (Amazon Bedrock), the Claude API beta endpoint that permanently deletes a Managed Agents session, the example sends `anthropic-version` as `2026-10-21` and `anthropic-beta` as `managed-agents-2026-04-01`:

```bash
-H 'anthropic-version: 2026-10-21' \
-H 'anthropic-beta: managed-agents-2026-04-01'
```

The version header is a plain date string, while the beta value combines the `managed-agents` name with its own date. This endpoint marks both headers as optional, with `anthropic-version` typed as a string and `anthropic-beta` as an array of `AnthropicBeta` values.